Resubscribing to Claude after a break may not bring back everything that was left unused on the earlier plan. One item with no guarantee of returning is the limit reset. Anyone who cancels a Claude Pro, Max, or Ultra subscription while holding unused limit resets should use them before the plan's end date instead of saving them for a future subscription.